An accountant moving into equity research has to decide how much weight shares and borrowings each get in a blended discount rate. Her instinct is to take both amounts from the balance sheet.

Task 3 (Valuation Analysis) of the initiating-coverage skill, in Anthropic's anthropics/financial-services repository, says to use market values, not book values, for the capital structure behind the weighted average cost of capital (WACC):

```
Market Value of Equity (E) = Share Price × Shares Outstanding
Market Value of Debt (D) = Total Debt (use book value if bonds not traded)
Total Value (V) = E + D
```

The weight of equity is E / V and the weight of debt is D / V. Book value is allowed in one case: debt whose bonds are not traded. In the skill's example, E is $5,000M (90.9%), D is $500M (9.1%) and V is $5,500M.